**Claude Tag, `mcp_oauth` credential, user signs in again. Which event do I match: updated or rotated?**

Neither. When a sign-in replaces the secret of an `mcp_oauth` credential in a Claude Tag Bundle, the Activity Feed reports two changes: one credential was created and another one was deleted. Code that matches only `ccr_agent_proxy_credential_updated` or `ccr_agent_proxy_credential_rotated` won't catch the replacement, so watch for the creation and the deletion.

Don't carry this over to `oauth2_authorization_code` credentials. A sign-in for that type records `ccr_agent_proxy_credential_rotated` with no Bundle ID, and the `id` stays the same. The feed records these changes only while the Compliance API is on for your organization, and the Claude Tag API itself is a beta for Claude Enterprise organizations.